A sales director at a wholesale bakery supplier has a team of reps who spend their days driving between cafés and grocers. The company already uses Claude, and she wants to know whether a tool built for reps on the road can be connected to it.

One candidate is Badger Maps (Standard), which is listed in the Claude marketplace on claude.com. Its page carries an "Add to Claude" option, which opens in a new tab, and that is the way offered to bring it into Claude. The listing describes the product in one line: "Badger Maps is the #1 field sales platform." That ranking is Badger Maps' own description of itself. Field sales here means selling in person, with reps visiting accounts along planned routes, which matches the work her team does.